**Everyone says the Google Doc opens next to the chat, but I don't get a side panel. Where does this work?**

Claude's live-editing pane for Google Docs, Sheets, and Slides works in two places: Claude on the web in Chrome, and Claude Desktop when the built-in browser is turned on. In other setups, use "Open in Google" instead.

You can still reach the file either way. Every file Claude creates or edits appears as a card in the chat. Selecting the card opens the file in the pane, and when the pane isn't available, selecting "Open in Google" on that card opens the file in your regular browser.